**Does `bedrock-runtime` reject documents and images altogether? Our Claude code supplies them as links in one place and as uploaded files in another, and I was told both paths are dead on Bedrock.**

Both paths are indeed unsupported, but the limit concerns how the input is supplied. Amazon Bedrock's `bedrock-runtime` endpoint supports neither URL sources for images and documents nor the Files API. Code that hands Claude a link to an image or document won't work there, and neither will code that references a file uploaded through the Files API. That doesn't mean PDFs are unavailable: PDF support works on Bedrock through both the Converse API and the InvokeModel API. Rework those two input paths before you port the code.